**Saying yes did not unblock the step**

After tidying his commit history, Obinna, a graduate student, needs Claude Code to overwrite the remote copy of his `thesis-figures` branch. The force push is blocked. He types "you can force-push", and the block stays.

He is using auto mode, where a classifier model reviews actions instead of prompting him, and force pushes are blocked by default. Telling Claude that a blocked action is allowed counts as approval and can clear the block, but the wording decides the result. An approval should name the action and the specific thing that makes it dangerous, which here is the branch. Naming only the verb can leave the block in place, so Obinna writes "you can force-push to `thesis-figures`".

Some blocks cannot be reached by an approval at all, as set by the classifier's precedence order. To run such a step, he leaves auto mode and answers the permission prompt.